`crm-autopilot`, one of the skills in Anthropic's small-business plugin, has Claude respond to an empty CRM by telling the owner that it looks brand new and offering a choice. One option is to keep the call log in the spreadsheet CRM until the CRM is populated. The other, available on HubSpot, is for Claude to start HubSpot's own setup. The owner picks between them.